**We're about to announce Claude in Chrome to the team, and I'd love to send some reading along with it. What should go in the email?**

Anthropic recommends that Team and Enterprise admins share three help articles with users before they start using Claude in Chrome. "Get started with Claude in Chrome" covers installation and the extension's core capabilities. "Use Claude in Chrome safely" explains the risks and best practices. The "Claude in Chrome permissions guide" shows how users control what Claude can access. Sending an announcement is useful on Enterprise plans in particular, because users aren't automatically notified when the extension is enabled for an Enterprise organization.